Organization webhooks are a Claude Platform feature for registering webhook endpoints at the organization level. The events they cover concern enforcement actions on the organization's user profiles. An organization registers the endpoints that should get these events, so the feature fits a team that wants its own systems to learn about enforcement actions on its user profiles.